**Handing a Message Batch from one job to another**

*One cron job submits our Claude batch at night and a separate job checks on it in the morning. What does the second job need to know?*

It needs the batch's `id`, a string like `msgbatch_01HkcTjaV5uDC8jWR4ZsDV8d`. Polling in the Message Batches API works by that identifier, and there are two places to get it.

The first is the response to the creation call, which includes `id`, so the night job can save it for the morning job. The second is the list endpoint, which covers all Message Batches in your Workspace. With the Python SDK, the morning job can print them and read each `id`:

```python
import anthropic

client = anthropic.Anthropic()

for message_batch in client.messages.batches.list(limit=20):
    print(message_batch)
```